A biology researcher wants to share her Python analysis script with her lab, but the credential for the Claude API sits on line three. The `python-dotenv` package lets the script read the Claude API key from a separate local file.

She creates a `.env` file in the project directory containing:

```
ANTHROPIC_API_KEY=your-api-key-here
```

That file must go into the source control ignore file (`.gitignore` for git) so it is not published. Then she installs the package:

```
pip install python-dotenv
```

and loads the key in the script:

```python
from dotenv import load_dotenv

import os

load_dotenv()
my_api_key = os.getenv("ANTHROPIC_API_KEY")
```

The variable `my_api_key` now holds the key, and the script itself contains no secret. This setup is for local work; in cloud environments, encrypted secret storage is preferred to dotenv files.